Mariko, who ran operations for a small logistics firm, was planning her day at Code w/ Claude 2026 and wanted one hands-on slot before lunch in which she would build an agent herself. The session that matched was "Ship your first Managed Agent," a workshop led by Koki Yoshida of Anthropic and scheduled for 11:00 – 11:45.

The timing needed some care. Lunch was listed from 11:45 to 13:30, so the workshop ended just as lunch began. It overlapped, however, with Yuta Hayashi's Builder stage talk "How to integrate Claude into your daily life," scheduled for 11:30 – 12:00 and presented in Japanese, so she could not attend both in full. She marked Yoshida's 45-minute workshop and noted that the next workshop, Sam Jiang's "Agents that remember," followed at 12:00 – 12:45.